The inference provider that an organization's Claude Desktop deployment configuration tells members' desktop apps to use is reported in the Compliance API feed (`GET /v1/compliance/activities`) each time an administrator creates or replaces that configuration. The reported value reflects the state after the update and is `"vertex"`, `"mantle"`, `"gateway"`, `"foundry"`, `"bedrock"` or `"unspecified"`. It appears in the `provider` field of the `claude_desktop_deployment_configuration_updated` activity.